**`_project_stage`**

`_project_stage` is the Python helper that ends the vector, full-text and hybrid pipelines in the Claude Cookbook's MongoDB Atlas recipe for Claude Managed Agents. It returns a `$project` stage that includes every field in the config constant `PROJECT_FIELDS` and sets `_id` to 0. The hybrid builder calls it with `with_score=True`, which also adds `score` as `{"$meta": "score"}`.

```python
def _project_stage(with_score: bool = False) -> dict:
    proj: dict[str, Any] = {f: 1 for f in PROJECT_FIELDS}
    proj["_id"] = 0
    if with_score:
        proj["score"] = {"$meta": "score"}
    return {"$project": proj}
```